**Comparison: a legible codebase and a legible warehouse**

Coding agents perform well, Anthropic's data team argued in June 2026, partly because codebases are legible. The team holds that a data warehouse can be equally legible to an analytics agent, on one condition: its metadata must be treated as a first-class product and maintained with the same rigor as the transformations themselves.

| Setting | What makes it legible |
|---|---|
| Codebase | READMEs, type signatures, docstrings |
| Warehouse | Column and table descriptions, canonical metric definitions, grain documentation, valid value ranges, lineage, ownership, model tiering |

Two further practices from the team shape what an agent finds when it looks for a concept.

The first concerns the datasets. Anthropic recommends fewer, more heavily governed logical models: a small curated set of canonical, single source-of-truth datasets that are clearly owned, consumption-ready and discoverable, with near-duplicates aggressively deprecated. This does not eliminate physical rollups and caches, which still matter for cost and performance. They should be derived mechanically from the canonical models so that they never act as alternatives to them. The aim is for a search on a concept to return a single governed answer.

The second concerns the reference docs that the team's agents load, which are written for retrieval by an LLM. Each describes tables by grain (what one row represents), scope and exclusions. The docs explain how gotchas work, for example "exclude known free-email domains, but keep custom ones like anthropic.com". They also carry explicit routing triggers, such as "IF the question is about experiment lift… DO NOT use for raw event counts". Prescriptive recipes that go stale are left out.